Drawing a webview does not force a choice between the two Zoom Apps Layers API modes, because immersive mode (the whole meeting view) and camera mode (the user's own camera feed) both support it. The call that does it is `drawWebView`. In the partner-built Zoom plugin's camera mode example, it serves interactive overlays controlled from the sidebar app, and it can cover just the bottom third of a frame sized `rtWidth` by `rtHeight`:

```javascript
await zoomSdk.drawWebView({
  x: 0, y: rtHeight * 0.67,
  width: rtWidth, height: rtHeight * 0.33,
  zIndex: 2
});
```